**Q: MCP 2026-07-28: how does my server ask the client for roots, sampling or user input?**

Through the Multi Round-Trip Requests (MRTR) pattern, and only that way. The 2026-07-28 Model Context Protocol specification says servers MUST send server-to-client requests such as `roots/list`, `sampling/createMessage` or `elicitation/create` using MRTR. Sending them as independent, server-initiated requests is no longer supported.

In practice the server places these requests inside its response to a client request. It returns an `InputRequiredResult`, a result that signals more input is needed, and lists what it wants in the `inputRequests` field. That response is allowed on `prompts/get`, `resources/read` and `tools/call`, and servers MUST NOT send it on any other client request.